**I've already split my document into chunks. How do I build and query the BM25 store in Python for the Claude with Google Cloud's Vertex AI course?**

In Anthropic's Claude with Google Cloud's Vertex AI course, the BM25 lexical (exact-term) search store is the `BM25Index` class. Create an instance, add each chunk with `add_document()` as a dictionary with a `"content"` key, then call `search()` with your query:

```python
# Create a BM25 store
store = BM25Index()

# Add documents to the store
for chunk in chunks:
    store.add_document({"content": chunk})

# Search the store
results = store.search("What happened with INC-2023-Q4-011?", 3)
```

Here `chunks` holds your text chunks. For this query, BM25 treats "INC-2023-Q4-011" as a rare, important term and prioritizes the chunks that contain it.